Half-right answers worry Dev, who maintains a question-answering assistant for a university library. When a student asks about renewal options and the assistant gives one of two, he doesn't want an automated grader to wave it through.

The evaluation in the Claude Cookbook's retrieval augmented generation (RAG) guide, published July 2, 2024, shows a grader that was strict on this point. A Claude model acts as judge, compares each generated answer with a reference answer, and gives a true or false verdict. In the recorded run, Claude 3.5 Sonnet marked partially correct answers false when a critical element of the reference was missing. One answer failed for giving only one of two expected methods. Another failed partly because it left out RLHF (reinforcement learning from human feedback). To apply this approach, Dev writes reference answers that include every element he considers essential, such as both renewal options.